**If I detach a Claude Tag Bundle from a Slack workspace and reattach it next week, do my stored target IDs go stale?**

They stay valid as identifiers. A Bundle target is the record of one Bundle attached to one Slack channel or workspace, and its ID is fixed for that pairing: the same Bundle with the same channel or workspace always gets the same target ID, including after a detach followed by a new attach.

Treat the value as opaque, though. It is never the Slack channel's or workspace's own ID, so don't substitute a Slack ID for it or try to parse meaning out of it. These rules hold for the Claude Tag API, a beta available only to Claude Enterprise organizations.